**I couldn't make it to Anthropic's developer event in San Francisco in 2026. A coworker told me it was recorded, so I can still watch it. Is that right?**

Your coworker is right. The event is Code w/ Claude, Anthropic's developer conference, and content from the San Francisco edition was captured on recordings. Anthropic describes them as keynotes, demos, and conversations with the teams behind Claude, "Recorded at Code w/ Claude 2026 San Francisco and ready to replay." Missing the conference in person therefore doesn't shut you out of that material, since those three kinds of content are available to replay.